Marta maintains the backend of a tutoring product built on Claude. When a customer renames their business, her code fetches the customer's record from the Claude API and sends every field back, because she fears that anything missing will be wiped.

That round trip is unnecessary. The Claude API's Update User Profile endpoint, `POST /v1/user_profiles/{user_profile_id}`, performs a partial update. It changes the details that she sends and leaves the other fields as they are. A user profile is the record of an entity that a platform serves through the API, such as an end-user of its product. For a rename, Marta sends only the name:

```bash
curl https://api.anthropic.com/v1/user_profiles/$USER_PROFILE_ID \
    -H 'Content-Type: application/json' \
    -H 'anthropic-version: 2026-10-21' \
    -H "Authorization: Bearer $ANTHROPIC_API_KEY" \
    -d '{"name": "Brightpath Tutors"}'
```

The stored access type, metadata and external user details stay untouched.